**Passing a plain hash to `#add_tools` in the Ruby tool runner**

*Can I give `add_tools` a hash instead of a tool class, say for web search? Will the Anthropic Ruby SDK's beta tool runner execute it for me?*

A hash is accepted, but the runner won't execute it. With the `inline-tools-2026-09-15` beta passed in `betas:`, a raw definition is sent as given and never run by the tool runner. That covers server tools:

```ruby
runner.add_tools({type: "web_search_20250305", name: "web_search"})
```

It also covers client tools with nothing to run behind them, and a call to one of those gets the "not found" error result. Watch the names: a raw definition stops a tool of the same name from running. For a tool the runner should execute, add an `Anthropic::BaseTool` instead.